**My MCP server added a new prompt at runtime. How does the client find out?**

In the Model Context Protocol (MCP) 2026-07-28 specification, the server can send `notifications/prompts/list_changed`, whose schema type is `PromptListChangedNotification`. It travels from server to client and says that the list of prompts the server offers has changed. The notification is optional.

There is one condition on delivery. It only arrives on a `subscriptions/listen` stream, and only when the client asked for it through the `promptsListChanged` filter field. A client that never set that field will not hear about your new prompt this way.

```json
{
  "jsonrpc": "2.0",
  "method": "notifications/prompts/list_changed",
  "params": {
    "_meta": {
      "io.modelcontextprotocol/subscriptionId": "listen-1"
    }
  }
}
```